**When Claude Code can't read a configuration file**

Two files with similar roles in Claude Code produce different errors when they can't be read. `~/.claude.json` stores account details and per-project state. `.mcp.json`, in a project directory, is the file for project-scope MCP servers.

An unparseable `~/.claude.json` stops `claude import`. That subcommand consults the file to check availability, and it lacks the recovery dialog of the interactive session. It therefore exits with code 1 and prints ``Could not read Claude Code config — run `claude` with no arguments to recover it.`` Following that instruction starts Claude Code, which notices the invalid file and offers a reset. Someone who wants to preserve manual edits should repair the JSON syntax in an editor instead. Either way, the last step is running `claude import` again.

The check on `.mcp.json` concerns file type and size. Commands that read it include `claude mcp remove`, and `claude mcp add` or `claude mcp add-json` when given `--scope project`. If the file in the current directory isn't a regular file, or is larger than 2 MiB, they exit without reading it:

```text
Can't read .mcp.json: it isn't a regular file or is larger than 2097152 bytes. Fix or remove it, then run the command again.
```

The remedy is to look at what sits at that path, then replace it with an ordinary JSON file in the project-scope format or delete it, and repeat the command. Versions before v2.1.257 behaved worse with such paths. A FIFO there made the command wait forever in silence, and a symlink to a device file like `/dev/zero` made memory grow until the process was killed.